Archiving an organization's evidence request is named by the tool `action__ARCHIVE_ORG_EVIDENCE_REQUEST`, and adding evidence is named by two others, `action__ADD_MANUAL_EVIDENCE` and `action__ADD_MONITOR_CUSTOM_EVIDENCE`. Evidence is also one of the subjects that the plugin's description says authorized organization users can search and manage with its help. The plugin that lists these three tools in the Claude marketplace is Sprinto.